The prefix check still applies after a compaction. Anthropic tested this on Claude Opus 5.5 and Claude Fable 5.2 with requests that edited the system prompt or `tools` while sending earlier thinking blocks back. Those requests received a 400 error, including when sent as the first request after a compaction at a token threshold. Compaction keeps a long Claude API conversation from carrying its whole history forward, but in this test it did not make such edits acceptable. Send them in `messages` where the platform supports it.